**Q: My hunch is that small teams get more speed out of AI coding than big ones do. Did DoorDash find that?**

Yes, according to DoorDash co-founder Andy Fang. When Boris Cherny, the creator of Claude Code, asked him what accelerates development, Fang's first answer was smaller teams, which he called "a great accelerant." His explanation was about ownership and coordination. On a small team, each person can own a thing or a couple of different domains, so people need to coordinate less with one another and are less likely to step on a teammate's toes by accident. Fang offered this as a lesson from DoorDash's own experiments with AI-driven development.